Two boxes confuse the developer of a theater company's box-office MCP server: where Claude should trade the sign-in for a token, and whether the optional registration box needs anything. The identity provider is private and already has an MCP tunnel route named `auth`.

These fields belong to **Tunnel OAuth configuration**, the Claude Enterprise connector setting that stores OAuth URLs. **Token endpoint** is the endpoint's `https://` URL on the route's tunnel hostname, and **Registration endpoint (optional)** is the same kind of URL:

```
Token endpoint:        https://auth.abc123.tunnel.anthropic.com/oauth/token
Registration endpoint: https://auth.abc123.tunnel.anthropic.com/oauth/register
```

Whether to fill the second one depends on the OAuth client. Dynamic client registration requires the registration endpoint. If the theater registered its own OAuth client with the authorization server, the registration field must be left blank.